**New to the Go SDK here. My tool runner is already going and the user typed a follow-up. How do I slip another message into the conversation?**

You have two options with the Anthropic Go SDK's tool runner, the helper that loops between Claude and your tools. One is to append to the exported `Params.Messages` slice yourself, and the other is the convenience method `AppendMessages`. Pick one of these:

```go
// Direct field access
runner.Params.Messages = append(runner.Params.Messages, anthropic.NewBetaUserMessage(
	anthropic.NewBetaTextBlock("Now check the weather in London too"),
))

// Convenience method
runner.AppendMessages(anthropic.NewBetaUserMessage(
	anthropic.NewBetaTextBlock("Now check the weather in London too"),
))
```

One warning applies to the streaming runner when you use the `compact-2026-09-04` beta to summarize the history. Don't replace or append to `Params.Messages` while the compaction response is streaming, or the stream ends with an error.